Consultants at Nadia's agency have linked their work computers to Claude through the desktop app. As the Claude Enterprise admin, she has to decide whether someone on a phone at the airport, or a task running on a timer overnight, should be able to use those machines, and how a newly bought tablet gets accepted.

Two settings in the unified Claude experience, the merged Chat and Cowork, handle these questions: Computer access and Trusted Devices. They control whether web, mobile, and scheduled tasks can use a member's linked computer, and they require members to verify each new device. A linked computer lets Claude work with local folders, local MCP servers, and applications, and linking stays optional. Nadia should check Computer access before piloting the unified experience.